One sandbox per session is a way of running Claude Managed Agents self-hosted sandboxes (beta) in which each session gets its own sandbox on infrastructure you control. The sandboxes can be launched in three ways: with the Helm chart on Kubernetes, with a spawn script, or with the SDK poller. Anthropic still runs the agent, and the sandbox executes its tool calls.